**Q: Saved `effortLevel` as `max` via `updateSettings()` in the TypeScript Agent SDK. Nothing in my settings file. Bug?**

That's the intended behavior. `max` is session-only, so passing it to `updateSettings()` writes nothing.

For other levels, the `Query` object's `updateSettings()` method, called with the `"userSettings"` source, accepts `effortLevel` and saves it as the default effort level for the session's current model. Look for it under `modelSettings` in your user settings file.

Check your version too. The `"userSettings"` source requires TypeScript SDK v0.3.277 or later, the release that bundles Claude Code v2.1.277. Whichever value you pass, the running session stays at its current effort level; `applyFlagSettings()` is the method that changes the live session.